**Must I split a big generation so that each stream finishes inside 10 minutes?**

*I'm designing a report generator with the Anthropic Go SDK and planned to chunk the work around that limit.*

There's no need to chunk for that reason. The SDK has two default 10-minute limits per attempt, and neither caps how long a stream runs in total. One is the timeout for non-streaming Messages requests. The other is how long the default HTTP client waits for the response headers.

What can end a stream by default is silence: once it has started, it fails after 5 minutes with no data. `option.WithStreamIdleTimeout()` changes that limit, and `0` turns it off. If you want a ceiling on the entire call, pass a context that has a timeout.